**Q: One of our users chose "1M context window" in the Claude Desktop model picker, but the model is a custom ID from our LLM gateway. What size does the session think it has?**

It assumes 1M tokens. When the user picks the **1M context window** entry, a Claude Desktop session on an LLM gateway assumes a 1M-token context window for any model ID, whether or not it recognizes that ID. The same applies to the single picker entry that the `prefer1m` or `modelPrefer1mContext` setting produces.

The figure is an assumption, because the session can't read the real window from the provider through a gateway. If your gateway or provider accepts less than 1M tokens for that model, requests past the lower limit fail.